**Going back to the old CA: two options before revoking**

Going back to the old certificate authority (CA) on a Claude Enterprise MCP tunnel doesn't guarantee that every proxy has followed. One of them, perhaps on an added host, might still serve a certificate issued by the new CA. Before revoking any CA, pick one option:

- Add the new CA's fingerprint to the list of CAs in use.
- Finish going back to the old CA on each host first.

A research preview tunnel must be on release 3.0.0 or later for this to apply.